An agent client that replays the entire conversation on each follow-up call to the Claude API may notice a mismatch if it tallies tokens itself: its own count might not equal the budget the model is following. Resent history does not draw the budget down again, because what counts is the tokens Claude has processed within the current agentic loop. That is how the countdown for task budgets, a beta feature, is defined.